**Troubleshooting: I can't find Claude's voice sharing setting**

*Symptom:* You use voice mode or dictation in Claude and want to share your recordings with Anthropic, but you can't find **Allow us to use your voice data**.

*Check 1: Which app are you using?* The setting doesn't appear on the web or in Claude Desktop. Sharing voice recordings currently works only in Claude for iOS and Android. Anthropic doesn't keep recordings from voice mode or dictation on the web or in Claude Desktop, so there is nothing to configure in those places.

*Check 2: Which plan are you on?* The option covers voice mode and dictation on Free, Pro, Max, and Ultra plans. It isn't available on Team and Enterprise plans. Organizations with zero data retention (ZDR) are also excluded.

*Check 3: Are you looking in the right place?* On Claude Mobile, open Settings > Privacy. If you're in voice mode, the settings button in the bottom left corner also gets you there. From this screen you can turn off **Allow us to use your voice data** to stop sharing new recordings, or switch between "Ask each time" (you decide one conversation at a time) and "Always allow" (eligible conversations are shared automatically).

*What happens to audio when sharing isn't on?* By default, Anthropic doesn't keep audio from voice mode conversations or dictated prompts. Claude converts your speech to text, the recording is deleted, and the text goes into your chat history. Your privacy settings treat that text like the rest of your chats, so a choice not to share chats to improve Claude still holds.